The unified HIPAA configuration keeps some cloud features running for a Claude Enterprise organization that moves to it from chat only. Cloud sessions, Remote Control, and cloud scheduled tasks stay on only if they were already on and available to members. A feature that was off, or never set, is off after the configuration is applied. Remote Control has an extra condition: it stays on only if cloud sessions do. Unified Claude, which combines chat and Cowork, starts off.